**We run Claude Managed Agents in a self-hosted environment. I'd like our nightly scheduled job to pull in a GitHub repo and a couple of files. Will that work?**

Not with a self-hosted target. For a scheduled deployment (the beta Managed Agents feature that starts sessions on a cron schedule), `file` and `github_repository` resources require a cloud environment. If your nightly job depends on either resource type, point the deployment at a cloud environment. Memory stores are different: a deployment that targets a self-hosted environment can attach them. You do that through the API or the SDK, since the deployment form in the Claude Console doesn't currently offer memory stores for self-hosted environments.